**How an administrator could track a Claude Sonnet 3.5 migration in autumn 2025**

Anthropic announced on August 13, 2025 that `claude-3-5-sonnet-20240620` and `claude-3-5-sonnet-20241022`, the two Claude Sonnet 3.5 models, were deprecated and would be retired on October 28, 2025. It advised migrating to Claude Sonnet 4.5, `claude-sonnet-4-5-20250929`, for better performance and capabilities. These steps show how an administrator could have followed such a move with tools released around the same time.

1. **Label the report.** On August 18, 2025 the Admin API added an endpoint, Organization Info, for retrieving organization information. A reporting script could call it to record which organization a report described.

2. **Take a baseline.** The Usage and Cost API, released the same day, gave administrators programmatic access to their organization's usage and cost data. Saving the figures before the switch made a later comparison possible.

3. **Watch the cutover.** From September 5, 2025, the Usage page in the Console offered rate limit charts. They tracked API rate limit usage and caching rates over time, so a shift in either one after the switch was visible there.

4. **Report Claude Code separately.** For developers' use of Claude Code, the Claude Code Analytics API launched on September 10, 2025. Its metrics were aggregated by day and included productivity metrics, tool usage statistics, and cost data.

5. **Finish before the deadline.** The Claude Sonnet 3.5 models were retired on October 28 as scheduled, and all requests to them returned an error afterward.